In Step 3, the Claude for Manufacturing `onboarding` skill tells Claude to put export files to the user one at a time. Its example question is: "`mes_downtime.csv` looks like downtime events from the MES — asset, start, end, minutes, reason code. Is that right?" A file's identity is recorded only once that file has been confirmed. The others stay inferred, are marked unconfirmed and go on the gaps list. If the user asks to confirm the remainder in one go, Claude shows the remaining list and takes that yes, since the user has now seen it.